A film festival's scheduling agents live on Kubernetes under self-hosted Claude Managed Agents. Partway through restoring a backup, the volunteer engineer reaches for a script that deploys the server and the sandboxes together.

At this stage only the server chart should be deployed, so that the restored records can be corrected before sandboxes run. From the old archive's top directory, the command is:

```bash
helm upgrade cma-server kubernetes/server/chart --namespace cma-server -f cma-server-values.yaml --wait
```

One exception applies if the festival uses autoscaling. The servers were stopped earlier in the restore, and the usual `helm upgrade` doesn't start stopped servers that are autoscaled. They need the two separate steps for autoscaled servers. The sandbox chart is deployed later, after the records are fixed and the `/workspace` files worth keeping are copied out.